A worker thread in a real-estate listing generator seems frozen: it sent a prompt to Claude three minutes ago and is still waiting for the complete reply. The developer, who never configured any time limit in her Java code, fears the call could hang forever.

It has a limit. In the Anthropic Java SDK, a non-streaming request, one that returns the whole response at once, times out after 10 minutes by default. Three minutes is well inside that window. Timeouts are also among the errors the SDK retries, up to two times by default. If 10 minutes is too patient for listing copy, she can shorten it for one call through `RequestOptions`, or for every call through the client builder's `timeout` method, for example with `Duration.ofSeconds(30)`.